`Anthropic.APIConnectionError` in the Claude TypeScript SDK stands for any connection failure before a response arrives. A client timeout counts as one and also has the narrower class `APIConnectionTimeoutError`, which should be tested first. Mid-stream drops are separate: `client.messages.stream()` throws `AnthropicError`, while a request made with `stream: true` throws the runtime's own error, such as `TypeError`.

```typescript
try {
  await send(); // your request code
} catch (err) {
  if (err instanceof Anthropic.APIConnectionTimeoutError) { /* timeout */ }
  else if (err instanceof Anthropic.APIConnectionError) { /* other failure */ }
}
```